Claude Security, Anthropic's vulnerability scanning product, starts working once a team connects a GitHub repository. It scans the repository with Claude Mythos 5.1 and returns validated findings, each with a confidence rating and a suggested patch. The team can open these in Claude Code on the web and make the fix there, using the models available in its own account.